To guess the URL for a plugin administration task in Claude Enterprise, ask whether the task concerns a plugin or a marketplace. Work on a plugin itself, its versions, its installation settings (who can use it) or its shares (who a member shared it with) starts at `/v1/organizations/plugins`. Work on a marketplace starts at `/v1/organizations/plugin_marketplaces`. Those five resources, with 18 endpoints among them, make up the Plugins API.